**A friend's organization-restricted Compliance API key shows sign-outs in the Activity Feed, but mine didn't when the change was announced. Is my key broken?**

Probably not. Starting December 8, 2026, Compliance API keys restricted to one organization began returning more of the Activity Feed: sign-ins, sign-outs, and changes to the parent organization's security settings. The change reached parent organizations gradually, so two companies could see it at different times. Keys for the parent organization returned the same activities as before.

Also check your paging logic. A page can hold fewer than `limit` activities even when more remain, so a client that stops at a short page can miss entries. Keep requesting pages until `has_more` is `false`.